**SEP-985 and how MCP clients locate protected resource metadata**

SEP-985, titled "Align OAuth 2.0 Protected Resource Metadata with RFC 9728," is a Standards Track proposal for the Model Context Protocol (MCP). It was created on 2025-07-16 by sunishsheth2009 and submitted as PR #985. Its status is Final, and it is preserved as a historical record of the design as accepted. Later protocol changes are not reflected in it, so the authoritative requirements are those in the current MCP specification and its changelog.

Protected resource metadata is the information an MCP server, acting as an OAuth resource server, returns to tell a client which authorization server to use. At the time of the proposal, the MCP spec required a server that answered with 401 Unauthorized to use the HTTP WWW-Authenticate header to indicate where that metadata was located.

RFC 9728 is looser on this point. Its Section 5 states that a protected resource MAY use the WWW-Authenticate response header field to return a URL to its metadata. SEP-985 read this as room for MCP to become more flexible and still comply with the RFC, and it set this rule:

```
Clients MUST interpret the WWW-Authenticate header, and fallback to probing for metadata if not present.
Servers SHOULD return the WWW-Authenticate header
```

The server half of the rule is slightly stronger than the RFC on purpose. SEP-985 chose SHOULD over MAY because the header makes other features easier to support, incremental authorization among them. A client might request a tool that needs additional scopes, and a WWW-Authenticate challenge can then indicate which scopes those are.